**`PhoneFailedReason_Block_*` codes in the Zoom Windows Meeting SDK**

Three phone error codes in the Zoom Windows Meeting SDK begin with `PhoneFailedReason_Block_`, and each means that a call was blocked. `PhoneFailedReason_Block_No_Host`, code 6, means that the call-out was blocked before the host joined. `PhoneFailedReason_Block_High_Rate`, code 7, means that the call was blocked due to high cost. `PhoneFailedReason_Block_Too_Frequent`, code 8, means that it was blocked due to high frequency. They are listed in the partner-built Zoom plugin's troubleshooting guide for SDK v6.7.2.26830.